**A teammate destroyed an `anthropic_beta_agent` and our nightly deployment stopped too. Nobody targeted the deployment. Is that a bug?**

That is the expected behavior of the Anthropic Terraform provider. For Claude Managed Agents, `terraform destroy` on an `anthropic_beta_agent` archives the agent permanently, and the agent's deployments are archived along with it. To keep a deployment, move it to a new agent first, and destroy the old agent afterward.

Destroying an `anthropic_beta_deployment` directly is just as final: the deployment is archived permanently, which ends its schedule. Both resource types call beta APIs.

Some of the provider's resources have deletion protection, which is on by default. While it's on, `terraform destroy` stops with an error instead of destroying the resource.